**`IP validation failed` in the MCP tunnel proxy log (Claude Enterprise)**

*My tunnel's proxy logs `IP validation failed` when it tries to reach my MCP server. What is it checking?*

The proxy is checking whether the server's address falls in an allowed range. It connects only to addresses inside such a range and logs `IP validation failed` for anything else. By default, the RFC 1918 private ranges are the only ones allowed. If your MCP server has an address outside them, you can allow another address range.

IP version is a second constraint. Connections from the proxy to MCP servers use IPv4 only, so the server has to be reachable over IPv4 as well as sitting in an allowed range.